**The button handle that stopped working**

Omar built an assistant that renews library loans on a catalogue website. It identified the "Renew" button once, moved on to the next page and then tried to use the same identifier again. The identifier no longer worked.

The identifier is a `BrowserRefTarget`, the Claude Messages API's way of pointing at an element on a page:

```json
{ "type": "ref", "ref": "ref_7" }
```

Its `type` is `"ref"`, and the `ref` string, such as "ref_7", is returned by a prior `read_page` or `find` result. Two limits apply. A reference is scoped to the tab that produced it, and it becomes stale after navigation or a major re-render. Omar's assistant navigated, so its reference went stale. It needs a new `read_page` or `find` result from the tab it is acting in, and it should use a reference from that result.